**Q: My architecture board wants to know whether we must conform to the requirements that come out of the MCP Enterprise Interest Group. Are they mandatory?**

They aren't. Because it is an Interest Group, the Model Context Protocol (MCP) Enterprise Interest Group produces no binding deliverables. Its use cases, its problem statements, and its functional and non-functional requirements are all non-binding. They serve as input to other groups, and concrete changes to the MCP specification are driven through the appropriate Working Groups. The documents on the group's plan are discussion outputs, so your board can read them as practitioner evidence and recommendations.